**Three moments to ask "is this customer still linked?"**

With Linked billing in Claude Platform OAuth, a customer approves your app to bill requests to their Claude organization. Claude Platform OAuth is a Beta Service: endpoints, parameters and behavior can change, and it might not be suitable for production use. The customer can withdraw at any time through their Linked platforms page at platform.claude.com/keys/linked-platforms, and Anthropic won't inform your app. Your back end learns the status by checking it, with `GET /v1/user_profiles/{id}` and your operator service account's access token. What you choose is the moment.

| Moment | What triggers the check | What the product does |
| --- | --- | --- |
| After a refusal | A customer-billed request is refused | Finds the cause of the refusal, then checks the link |
| Before billing | The customer starts something that bills them | Checks that one customer first |
| On a schedule | A timer | Checks every customer and refreshes its own view of who is linked |

Consider a transcription product. If it checks only after a refusal, a customer who unlinked on Monday still appears connected in the product until a billed request fails. If it checks when the customer clicks "Start job", it can ask them to link again before the job begins. If it sweeps all customers every night, its account list catches up by morning, even for customers who started nothing.

The first approach reacts to a failure, and the other two look ahead. Frequency carries a trade-off: more checks reveal an unlink sooner and cost more requests. An hourly sweep sends 24 times as many status checks as a daily sweep over the same customer list.